Quick write, the beta dictation feature in Claude Desktop, is used by holding down a key while speaking, once the feature has been turned on in settings. The key is Right Command on macOS and Right Ctrl on Windows and Linux. With the key held, the user says what they want to write, speaking the way they would normally talk.